Python 3.10 is the oldest version that the Anthropic Python SDK (the `anthropic` package) runs on; any later version also qualifies. Separately from the interpreter requirement, moving from a 0.x release of the SDK to v1 brings breaking changes. They are listed in the v1 migration guide, `MIGRATION.md`, kept in the `anthropics/anthropic-sdk-python` repository on GitHub at https://github.com/anthropics/anthropic-sdk-python/blob/main/MIGRATION.md.